Two engineers on a genealogy research agent disagree about its swelling conversation. One wants old census-lookup outputs dropped, and the other wants the entire exchange condensed when space runs short. They assume that they are describing the same fix.

They are describing two separate Claude Platform features, and both pair with the Claude memory tool, which stores files that persist across conversations. Context editing clears specific tool results on the client, which matches the first engineer's wish to drop stale lookups. Compaction runs on the server and automatically summarizes the whole conversation when it approaches the context window limit, which matches the second.

The differences are location and scope: client versus server, and particular tool results versus the full conversation. With either one, the agent can record confirmed family links in files under `/memories` and read them back on demand.